**A `NotSupportedException` from a C# Vertex AI client**

When C# code that talks to Claude through Vertex AI hits `NotSupportedException` on a `UserProfiles` request, the exception is deliberate. Such requests are unsupported on this client, and the Anthropic C# SDK began throwing for them on 2026-10-20 with version 0.7.0 of the Anthropic.Vertex package. The class that raises it is `AnthropicVertexClient`.